**Glossary: skill and plugin data in a Claude Enterprise organization with CMEK**

**CMEK.** A customer-managed encryption key. On Claude Enterprise it encrypts chat content, including skills and plugins, plus chat and project attachments. Backups and snapshots inherit it. Skills provided by connectors have two exceptions, the cached list and the saved approval.

**Plugin version.** An item in the Plugins API. The customer's key encrypts its display name, description, version number, release notes, files, and component list, which names parts such as skills and commands.

**Cached skill list.** A per-connector list that Anthropic caches once an owner turns on skills from connectors. It holds each skill's frontmatter, such as name and description, and the paths, sizes, and hashes of the skill's files. Anthropic's key encrypts it.

**Saved approval.** The record of a user selecting **Always allow** to let Claude load a connector's skill, available when skills from connectors are on. It stores the choice with the connector's ID and the skill's name and version, under Anthropic's key.

**Security scanning.** The setting that scans skills and plugins. Under CMEK it can't be turned on, so installation happens with no scan. Claude Security (beta) is also off, regardless of settings.

**Skill and connector analytics.** Admin usage figures in the claude.ai analytics dashboard and the Claude Enterprise Analytics API. Under CMEK they omit usage in chat, including chat in the unified Claude experience that joins chat and Cowork. Custom connector names are hidden, and a placeholder replaces custom skill and custom plugin names. Claude smart reports and Claude Code contribution metrics from GitHub (beta) are off regardless of settings.

**Security posture attestation comment.** The only part of such an attestation that the customer's key encrypts.